Chasing faster responses in a customer chat widget, Tomás set `CLAUDE_CODE_MCP_STARTUP_WAIT_MS` to `0` in his Claude Agent SDK `env` option. The first reply still pauses sometimes, and he suspects the variable is broken.

It is working. The variable (Claude Code v2.1.274 or later) sets how long the first turn waits for stdio, HTTP, and SSE MCP servers, but three waits apply whatever its value, `0` included:

- A server that provides the `permissionPromptToolName` tool gets up to `MCP_TIMEOUT`, which is 30 seconds by default.
- An in-process SDK server, one that runs inside the application, gets up to `MCP_TIMEOUT` per connect attempt.
- A still-connecting named server, such as one with a tool listed in `allowedTools`, gets at least up to 2 seconds, so values below `2000` don't shorten its wait. Naming affects the wait from v2.1.284.

Tomás should check which of the three his widget uses.